Claude Mythos Preview has narrower data residency coverage than the other Mythos models. It is listed for `inference_geo`, the control for where inference runs, on the first-party Claude API only, in both the Messages API and Managed Agents. Claude Platform on AWS lists no Mythos model for data residency. Claude Models on Google Cloud (Anthropic managed) lists Mythos 5.2, Mythos 5.1 and Mythos 5, but leaves out Mythos Preview.